**Matching a pinned GitHub declaration in Claude Code**

Suppose your settings declare a plugin marketplace under `extraKnownMarketplaces` with the source `{ "source": "github", "repo": "acme-corp/claude-plugins", "ref": "v1.2.0" }`, and it isn't registered yet. Claude Code refuses an add whose source differs from that entry, so your input has to mirror it: the repository as written in `repo`, with the `ref` after a `#`. In a session, that becomes:

```text
/plugin marketplace add acme-corp/claude-plugins#v1.2.0
```